**Glossary: cache and content types in the Claude API Rust SDK**

These entries describe the `anthropic` crate, Anthropic's beta Rust SDK. In them, `params` is a `MessageCreateParams` from `anthropic::types::messages`, and `message` is the response to `client.messages().create(params).await?`.

**`cache_control` (on a block).** A setter that marks one block for prompt caching, the feature that lets later requests read prompt content from a cache. Example: `TextBlockParam::new(long_system_prompt).cache_control(CacheControl::ephemeral())`.

**`cache_control` (on the request).** The same setter name on the params. Writing `params.cache_control(CacheControl::ephemeral())` caches everything up to the last cacheable block, so no individual block has to be marked.

**`CacheControlEphemeralTtl::OneHour`.** The value for a one-hour TTL (time to live). It is used as `CacheControlEphemeral::new().ttl(CacheControlEphemeralTtl::OneHour)`, and that expression replaces `CacheControl::ephemeral()` as the argument to `cache_control(...)`.

**`ContentBlock`.** The type of each item in `message.content`, with one variant per kind of content.

**`ContentBlock::Thinking`.** The variant that holds the model's thinking when extended thinking is on. Its text is in the field `thinking`.

**`ContentBlock::Text`.** The variant that holds answer text, in the field `text`. It is a separate entry from any thinking block.

**`_ => {}`.** The catch-all arm. A `match` on `ContentBlock` always needs one, since the API can add variants:

```rust
use anthropic::types::messages::ContentBlock;

for block in &message.content {
    match block {
        ContentBlock::Thinking(block) => println!("Thinking: {}", block.thinking),
        ContentBlock::Text(block) => println!("Response: {}", block.text),
        _ => {}
    }
}
```